Could a middlebox alter a recipe quantity on its way in? A dairy cooperative's developer asks this before letting Claude update batch settings on an internal server, and also asks what intermediaries can see.

An MCP tunnel in Claude Enterprise encrypts the hop from Anthropic to your proxy with a TLS session. On that hop, networks and systems in between can't read or change MCP payloads. A system that only forwards or logs the hop, such as Anthropic's content delivery network (CDN), can't read the requests or their credentials there.

The guarantee is tied to that hop. On the first one, between the member's app and Anthropic, tool arguments and results pass through the CDN like any other Claude traffic, and the CDN can read them. The developer should record batch values as protected from Anthropic to the proxy and visible to the CDN before that.